An automatic pause is how a Claude Managed Agents (beta) scheduled deployment responds when a cron trigger meets an unrecoverable session-creation error. The trigger records a failed deployment run and then pauses the deployment. Causes include an archived subagent that the agent references, which gives `error.type: "agent_archived_error"`, as well as an archived environment or an archived vault. The deployment itself reports the cause: its `paused_reason.error.type` mirrors the `error.type` of the failed run.